A journalist notices that the odds attached to a story she follows look different from last month. She wants to see the current forecast, trace how it moved, and understand the reason for the move, all while working in Claude.

Mantic, listed in the Claude marketplace as "Explore judgemental forecasts", has a group of forecast tools that fits this. For finding and reading forecasts there are `list_forecasts`, `get_forecast`, `get_question_forecasts`, `inspect_forecast` and `get_forecast_structure`. For movement over time, the names to know are `get_forecast_history`, `compare_forecast_changes` and `explain_forecast_change`. One more, `get_forecast_cdf`, lines up with the listing's mention of examining cumulative probability distributions.

Her three aims map onto these names: `get_forecast` for the present, `get_forecast_history` and `compare_forecast_changes` for the movement, and `explain_forecast_change` for the reason. Mantic's listing says it helps users inspect probabilistic forecasts and their reasoning and review historical forecasts.